Background at the bottom, people in the middle, web overlay on top: that is the layer order in the immersive-mode examples of the Zoom plugin in Anthropic's knowledge-work-plugins repository. The background is painted on a canvas 1280 wide and 720 high and passed to `drawImage` with the value 0. `drawParticipant` calls use 1, and `drawWebView` uses 2. The Zoom Apps SDK field carrying these values is `zIndex`.

```javascript
canvas.width = 1280;
canvas.height = 720;
```